**Q: Before I trust the benchmark in Anthropic's contextual retrieval cookbook, what data was it run on, and how big was the gain?**

The Claude Cookbook guide "Enhancing RAG with contextual retrieval" (September 13, 2024) uses 9 codebases as its knowledge base. They come pre-chunked, and the chunking is a basic character splitting mechanism. The evaluation set holds 248 queries, each paired with a "golden chunk" that retrieval should find.

Performance is scored with Pass@k, which checks whether the golden chunk appears in the first k retrieved results. On this dataset, Contextual Embeddings (adding relevant context to each chunk before embedding) lifted Pass@10 from about 87% to about 95%. Both figures are approximate and describe this codebase dataset specifically.